Dynamic workflows suit most work in Claude Managed Agents (beta) that takes more than one agent. A workflow is an agent-written program that runs many agents in the background and combines their results, and it fits jobs with many pieces, jobs that parallelize, and long tasks that should complete sooner. Audits, migrations, deep research and cross-checking are typical. Each agent in a run consumes tokens, so set a session budget, which caps the session's spend with workflow runs included. The budget amount is in cents: "500" is $5.